**I'd like both subtitle files and a readable text log from a Zoom meeting's live transcript. Does the Zoom plugin show a way to get all of them in one pass?**

Its RTMS skill has a multi-format transcript example, in the partner-built Zoom plugin of anthropics/knowledge-work-plugins, that generates VTT, SRT and TXT simultaneously. When the stream starts, it makes a folder named after the RTMS stream ID:

```javascript
const streamId = payload.rtms_stream_id;
const baseDir = `recordings/${streamId}`;
fs.mkdirSync(baseDir, { recursive: true });
```

Each segment delivered to `client.onTranscriptData` is then appended with `fs.appendFileSync` to three files in that folder: `transcript.vtt`, `transcript.srt` and `transcript.txt`. Every entry has the form `userName: text`, and the speaker's name comes from `metadata.userName`.